After pointing the Claude apps gateway at the company's Okta org server, Sanjay sees that group restrictions have nothing to match. The id_token, the identity token returned at sign-in, is so slim that it leaves groups out.

The `userinfo_fallback` field in the `oidc` block of `gateway.yaml` handles this. When it is `true` and the id_token omits email or groups, the gateway fetches the missing values from the identity provider's `/userinfo` endpoint. The default is `false`, so Sanjay has to turn it on:

```yaml
oidc:
  userinfo_fallback: true
```

It is needed for the Okta org server, for Keycloak lightweight access tokens, and for ADFS minimal tokens. The id_token stays authoritative: userinfo only fills gaps, so a value already in the token is the one that counts.